Messaging and the relationships with investors are left to people in the operating model that Anthropic proposes for financial firms. Claude's part in that function is the routine work of meeting prep, letters and questionnaires. The seat in question is investor relations, which Anthropic's guide "The AI investment firm" places in the back office.